**An employee changed their email and our joins split in two**

*After a rename, one person shows up as two identities in our SIEM dashboards for Claude Compliance API activity. What should we key on?*

Key on `user_id`. It is a stable, opaque identifier for the user account, and it stays the same when the person's email address or display name changes. The value is also consistent across every Compliance API endpoint and activity payload, so it links one account's records wherever they appear.

In your SIEM (security information and event management system), join `actor.user_id` to your identity provider's stable user identifier, and use `actor.email_address` only when a stable ID is unavailable. Both fields are present when `actor.type` is `user_actor`, so check the type first.